Who is doing what by when, and why? Answering questions of this kind, the coordination of work, was identified as the largest challenge teams face by one of the companies in Anthropic's customer stories. Its platform links individual tasks and cross-functional projects to the strategic portfolios they support, and links those portfolios to the organization's top-level goals. The company that reached this finding and built that chain is Asana.